Extending a stored file's expiry after the fact isn't possible on Claude Platform: the time is chosen during upload and stays fixed. A six-month expiry can't be requested either, since the maximum is 90 days (7,776,000 seconds) and the minimum is 1 hour (3,600 seconds), always as a whole number counted from the upload. Reaching the expiry also isn't a guaranteed-deletion control for data handling. These rules govern the Files API upload parameter `expires_in_seconds`.

```typescript
await client.files.upload({
  file: await toFile(fs.createReadStream("report.pdf"), undefined, {
    type: "application/pdf",
  }),
  expires_in_seconds: 7776000,
});
```